**Q: Since Amazon Bedrock is just another `platform` value in the Anthropic Terraform provider, every resource type should work there too. Correct?**

A: No. Setting `platform = "bedrock"` manages Claude Managed Agents on Amazon Bedrock, and only three resource types are available there, along with their data sources: `anthropic_beta_bedrock_agent`, `anthropic_beta_bedrock_memory_store`, and `anthropic_beta_bedrock_memory`. The limit also runs the other way, because those types aren't available on any other platform. The provider block for Bedrock requires `aws_region` and `aws_account_id`:

```terraform
provider "anthropic" {
  platform       = "bedrock"
  aws_region     = "us-east-1"
  aws_account_id = "123456789012"
  workspace_id   = "proj_example"
}
```